**The Usage tab**

The **Usage** tab belongs to a published plugin's page in the developer portal for Anthropic's directory, at claude.ai/directory/manage. It shows four kinds of information about the plugin: installs, versions, runs, and error rates. A developer reaches a plugin's page by opening it from **Submissions** in the portal, and uses this tab to track how the plugin is used after publishing.